**`suspicious`: a one-line flag on a round**

`suspicious` is a string in a round's `summary.json` in the `/claude-api hillclimb` workflow for Claude-powered apps. It states, in a single line, a concern about a score jump from an LLM judge that the round's change cannot plausibly account for. Storing it there ties the concern to the variant, and the full report viewer shows it as a warning badge.

```json
{ "suspicious": "Score jump is too large for a small prompt edit; judge may be rewarding the new bullet formatting" }
```